**Reply to a new administrator: getting Access Transparency**

You asked how our organization could find out when Anthropic staff have looked at data we send to Claude. The feature for that is Access Transparency. It produces an audit record of human access by Anthropic personnel and delivers it through the Compliance API. It is available to eligible customers only, so check our contract terms or ask our Anthropic account representative about eligibility.

Start by finding out whether we have Enterprise Frontier Safeguards or Enterprise Data Controls. If we have either, there is nothing to request. On Claude Platform, Claude Platform on AWS and Claude Models on Google Cloud (Anthropic managed), the feature turns on automatically for a workspace once certain steps are taken in it. Keep a list of the workspaces where it is on, because any workspace without it gets no records.

To cover the whole organization, the sequence is:

1. You contact the account representative.
2. Anthropic confirms that we meet the eligibility criteria and enables the capability at the organization level. All workspaces are then covered.
3. `anthropic_access` activities, each marking a human view of covered content, appear in our Activity Feed.

On the reading side there is little to build. The events come through the Compliance API Activity Feed under the Compliance Access Key we already hold, with no new endpoint or credentials, and our existing export, audit and SIEM integrations keep applying. If you find the Compliance API switched off, turn it on and create a key.

One thing to tell the other admins: neither the Claude Console nor the API has a control for turning Access Transparency off.